**Q: I've added all my plugs in TRES and told Claude "that's all". What happens next, and how do the gap numbers get refreshed?**

A data collect comes next. When you indicate you are finished adding plugs, the `tres-recon-gaps` skill (TRES Finance plugin for Claude Code) instructs Claude to run the `triggerDataCollect` mutation, or an equivalent found by introspecting the schema with `get_schema_summary` if needed:

```graphql
mutation TriggerDataCollect {
  triggerDataCollect {
    success
    message
  }
}
```

The collect makes TRES sync the latest on-chain balances so that the reconciliation gaps update. After it completes, the skill has Claude tell you: "Data collect triggered — TRES will now sync the latest on-chain balances. The reconciliation gaps should update shortly."